**Reading TRES org settings without an org ID**

A query for TRES Finance organization settings carries no org ID, because the auth token determines the organization. It should also be narrow: Claude is instructed to select only the category that the question concerns, never every field at once. A question about cost basis could be answered with:

```graphql
query {
  admin {
    orgName
    organizationSettings {
      costBasisStrategy
    }
  }
}
```

This query structure and its rules are set out in the `tres-settings-management` skill of the TRES Finance plugin for Claude Code.